Mei's newsroom script asks Claude to sort a reader tip, research it and draft a summary, all in one giant request. She wonders whether to split the job into fixed steps, run some parts side by side, or let Claude decide what to do next.

Those design choices are the territory of "Agents and workflows", the eighth and last topic module of the Claude Academy course "Claude with Google Cloud's Vertex AI". It gives one lesson each to three workflow patterns: parallelization workflows, chaining workflows and routing workflows. It then covers agents and tools, followed by environment inspection. The final lesson, "Workflows vs agents", sets the two approaches side by side, which is the comparison Mei needs before redesigning her script. She can finish with the "Quiz on agents and workflows", which is followed by the course's final assessment quiz.